Tomás, a platform engineer at an online retailer, disabled a model in his company's Claude Enterprise admin settings. The warehouse software team, which runs Claude Code through Amazon Bedrock, can still select it.

The admin-settings model controls never reach Bedrock sessions. They also miss Google Cloud's Agent Platform, Microsoft Foundry, and Claude Platform on AWS. On those four providers the right tool is managed settings, the organization policy that takes precedence over a developer's local Claude Code configuration. Three keys replace the three admin controls:

- `availableModels` stands in for model restrictions and filters which models the picker shows.
- `model` sets the default model.
- `maxEffortLevel` caps the effort level.

Tomás therefore puts `availableModels` into the managed settings for the warehouse team's machines. If he also wants the automatically selected default model constrained, he adds `enforceAvailableModels`.